The OneSignal MCP server, a Model Context Protocol connector in the Claude marketplace, includes tools for users, aliases, identities and subscriptions on OneSignal's customer engagement platform. The listing names these six:

- `create_user`
- `create_subscription`
- `create_alias_by_subscription`
- `create_or_update_alias`
- `get_user_identity`
- `get_user_identity_by_subscription`

Four of the names begin with `create`, and the two that concern user identity begin with `get`.